A data engineer wants one timeline table for very different organization events: settings edits, card changes, early project shares, phone checks and new agents. She has started writing a separate parser for each.

The Compliance API lets her share most of that code. Activities from `GET /v1/compliance/activities` such as `parent_organization_settings_updated`, `payment_method_updated`, `pending_share_created`, `phone_code_sent` and `platform_agent_created` have these fields in common:

- `type`, which names the activity.
- `actor`, which is an `APIActor`, `UserActor`, `UnauthenticatedUserActor` or another actor kind.
- `id` and `created_at`, both optional strings.
- `organization_id` and `organization_uuid`, both optional strings that can be null.

She can map these to common columns, allow empty values in the optional ones, and expect more than one actor kind. Only the type-specific fields, such as `updates`, `invitee_email` or `agent_id`, need separate handling.